"Deploying Claude across your organization," a guide from Anthropic, sets out what counts as a successful Claude Cowork deployment. Plugins, which are used to customize Claude Cowork, do not have to be the same for every employee. The guide names two requirements instead. Every employee should be more productive than they are today, and there should be a clear path to the next rung of what the guide calls the adoption ladder.